**How do I add the memory tool to a Messages API call?**

Put an entry with two fields into the `tools` array of your Claude Messages API request (`POST /v1/messages`): the versioned `type`, which is `memory_20250818`, and the `name`, which is `memory`.

```json
[{"type": "memory_20250818", "name": "memory"}]
```

The name is fixed to that value. It is what the model uses to call the tool, and it is what appears in the `tool_use` content blocks that represent the model's tool use in a response. Code that handles those blocks should therefore look for `memory`, not for the type string. Unlike the browser and computer toolset entries, which carry no `name`, the memory tool entry includes one.